**Developing a Zoom Client View app without isolation headers**

During development, a Zoom Meeting SDK Web app using Client View may run without Cross-Origin-Opener-Policy and Cross-Origin-Embedder-Policy, the headers known as COOP and COEP. The Zoom plugin's SharedArrayBuffer guide handles that case at initialization by negating the page's isolation status, `window.crossOriginIsolated`, and passing the result to `ZoomMtg.init`:

```javascript
ZoomMtg.init({
  disableCORP: !window.crossOriginIsolated,
  // ... other options
});
```

The option that receives this value is named `disableCORP`.